**The endpoint-specific rate limit for Claude Academy enrollments**

`GET /v1/organizations/academy/enrollments` carries its own rate limit, which applies in addition to the Admin API's rate limit. An organization that sends too many requests for Claude Academy enrollments receives a 429. The response's `retry-after` header gives a number of seconds: let that time pass, then try the request again. Requests to this endpoint should go out one at a time.